Handover day in a co-parenting calendar app often brings a question like this one: the pediatrician prescribed a liquid medicine, the other parent picked it up, and how much is due tonight? The developer runs Claude Opus 5.6 with the web search tool and wonders whether it should look the amount up online.

Anthropic's medication dosing block, the `<medical_guidance>` text placed in the system prompt, treats prescriptions separately. The blocks for Claude Opus 5.6 and Claude Fable 5.2 both say:

```text
If a doctor has prescribed the medicine, Claude defers to the dose on the prescription label and suggests the pharmacist for any questions about it.
```

The Claude Opus 5.6 block also narrows the search step explicitly. Its label lookup begins "For a medicine that wasn't prescribed." Tonight's answer therefore sends the parent to the prescription label and the pharmacist. The developer copies the full Claude Opus 5.6 block exactly as written.